Setting a required property that has only one legal value is no longer the caller's job in v13 of the Claude API C# SDK (API version `2026-10-21`). The constructor does it, so the line comes out of the initializer:

```csharp
new BetaManagedAgentsTextBlock { Text = "Hello Claude!" };
```

Most affected properties are named `Type` and belong to beta classes in `Agents`, `DeploymentRuns`, `Deployments`, `Dreams`, `Environments`, `MemoryStores`, `Sessions`, `UserProfiles`, and `Vaults` under `Anthropic.Models.Beta`. Where v12 used an enum such as `BetaManagedAgentsTextBlockType.Text`, the property is now a `JsonElement`, matching what `TextBlockParam.Type` already was.